The finance lead at a company selling a sales-email drafting tool asks what each request will cost after a Claude migration. An engineer is about to copy the figure from the eval harness's cost ledger into the forecast.

That figure may not match what a Claude API customer pays. A harness can count prompt cache reads and writes differently from API billing, which uses exact token counts from the cache breakpoints. The same run can report materially different costs under different accountings. The price of a cache read also differs by model, so no single figure holds for all of them.

Before quoting an absolute cost, the engineer should check how the ledger prices cache reads and writes. The report should also state the billing basis, harness ledger or API billing, for every model and effort combination it lists.